**Pre-launch checklist for adding prompt caching to a Claude application**

Prompt caching lets the API pick up from a prompt prefix it has already processed. Work through these items before shipping it.

1. **Confirm the prompts repeat.** The large reductions in time and cost come from repetitive tasks and prompts with consistent elements. Good candidates include example-heavy prompts, bulky background or context, fixed instructions applied to many inputs, and lengthy multi-turn conversations.

2. **Confirm the platform.** The feature is stable, not beta, on each of these:
   - Claude API
   - Amazon Bedrock
   - Amazon Bedrock (bedrock-runtime)
   - Claude Platform on AWS
   - Claude Models on Google Cloud (Anthropic managed)
   - Claude Models on Google Cloud (Google managed)
   - Microsoft Foundry

3. **Decide who places the breakpoint.** A breakpoint marks the end of the cached prefix. A top-level `cache_control` field in a Messages API request leaves placement to the system. Putting `cache_control` directly on individual content blocks creates explicit breakpoints, the option for fine-grained control over exactly what is cached.

4. **Look up rates for the exact model, and the prompt size where it matters.** Claude Haiku 5.5 is priced by prompt length. Per million tokens, prompts of up to 100,000 tokens pay $0.10 input, $0.125 for 5-minute writes, $0.20 for 1-hour writes, $0.01 for hits and $0.50 output; longer prompts pay $0.50, $0.625, $1, $0.05 and $2.50. Cache hit multipliers vary among models, so do not carry one model's figure over to another.

5. **Know what is retained.** Prompt caching is eligible for zero data retention (ZDR), subject to restrictions on Covered Models. Prompts and Claude's outputs are not stored. KV cache representations and cryptographic hashes stay in memory for the cache lifetime (TTL) and are deleted promptly after expiry.